To find out whether a problem in a macOS Zoom Meeting SDK app lies in its custom interface layer, a developer can check whether the default UI still works. Rendering and feature-controller dependencies deserve another look once the SDK has been upgraded. Both recommendations are given by the Zoom plugin for Claude, at `partner-built/zoom-plugin` in anthropics/knowledge-work-plugins, whose macOS troubleshooting guide lists them as "Custom UI regressions".